**What does `enforceAnthropicSignIn` do in Claude Code's managed settings, and what can go wrong with it?**

With this key, a Claude Code session on a cloud provider or a gateway starts only when the developer is signed in to your organization, the one managed from the Enterprise Admin Console.

```json
{ "enforceAnthropicSignIn": true }
```

Two things can go wrong. Writing the value as `"true"` in quotation marks keeps Claude Code from starting at all, so leave it unquoted. The other problem involves computers that also run Claude Desktop on your provider. There, Claude Code refuses the sessions that Claude Desktop starts, even for a signed-in developer, which stops the Claude and Code tabs and scheduled tasks. Don't set the key on those computers.